**Which Claude model do I have to pick if my app reads PDFs? I don't want to build on something experimental.**

Any active Claude model will do, because all of them support PDF processing. The supported list includes `claude-opus-5-6`, `claude-sonnet-5-6`, `claude-haiku-5-5`, and `claude-haiku-4-5-20251001`, among others, so you can choose a model for other reasons and still send it PDFs.

On the stability worry: PDF support has stable status, not beta. What does differ is how you may supply the file on some platforms. Amazon Bedrock, for instance, accepts only base64-encoded PDFs, so check your platform as well as your model.